Claude Haiku 5.5 has two sets of prices on the Claude API, and the length of the prompt decides which set applies.

| Prompt length | Per million input tokens | Per million output tokens |
| --- | --- | --- |
| At or under 100,000 tokens | $0.10 USD | $0.50 USD |
| Over 100,000 tokens (long-prompt prices) | $0.50 USD | $2.50 USD |

Both the input rate and the output rate change at the threshold. A prompt of exactly 100,000 tokens is billed at the lower prices.